An item earns its place in a legal brief by carrying a clear next step or a reason for being there, which is what makes the brief actionable. Length is kept down by linking to underlying materials instead of copying them in full. These two expectations, actionability and concision, are stated in the general notes of the `/brief` skill, part of the legal plugin in Anthropic's knowledge-work-plugins repository.